**`addPlugins` (TypeScript Agent SDK)**

`addPlugins` is an option of `reloadPlugins()`, a method on the running query object that `query()` returns in the TypeScript Agent SDK. It takes a list of `SdkPluginConfig` entries, each with an absolute `path`, and loads plugin folders that were not in the `plugins` option when the session started. Claude Code handles the request in a single pass: it loads the new folders and reloads the plugins the session already had. The option needs Agent SDK v0.3.301 or later together with Claude Code v2.1.301 or later.